Version 1.67.0 of the Anthropic Go SDK (`anthropic-sdk-go`) was released on 2026-08-26 with three API changes. It introduced a thinking display mode named `updates`, which shipped as a beta feature. It added support for the Organization API endpoints. The third change filled in values of the `anthropic-beta` header that the Go SDK had been missing.